**Q: Tested my CLI's plugin hint via `claude -p`. No prompt, and the tag vanished from the output. Broken?**

That is the expected behavior. Claude Code shows the plugin install prompt only in interactive terminal sessions. In three situations it strips the `<claude-code-hint />` tag (the stderr line that recommends your official-marketplace plugin) and displays nothing:

- `claude -p` runs
- subagent runs
- hook command output

To see the prompt, start an interactive terminal session and have Claude run your CLI in the main conversation through the Bash or PowerShell tool. An interactive session is necessary but not sufficient, since other checks apply too. For example, analytics must be on, the session must be local and attended, and the plugin must not be installed already.